Inference hooks is open to integrations from security vendors. Anthropic built the Claude Enterprise feature, which sends prompts and tool call responses to a security server for an allow or deny verdict, on a webhook-based protocol with a documented schema. A vendor can build against that schema, and Claude Enterprise customers can then point their organization at the vendor's platform. The feature entered beta on August 5, 2026.